**Pre-launch checklist: a hand-written fallback to a second Claude model**

Work through these items before shipping code that catches `stop_reason: "refusal"` (the marker of a declined Claude request) and resends the request to another model.

**1. Confirm the platform.** Retrying a refused request on another model is stable on all of the following:
- Claude API
- Amazon Bedrock, and Amazon Bedrock (bedrock-runtime)
- Claude Platform on AWS
- Claude Models on Google Cloud, in both the Anthropic managed and the Google managed form
- Microsoft Foundry

**2. Check the request settings against the fallback model.** A retry gets no special treatment at validation. The second model checks the request the way it checks any other, so settings chosen for the first model must also fit the second. Anthropic's list "Settings to change in your own retry" names what to review.

**3. Account for a cold cache.** The prompt cache on the second model starts cold. The retry writes the prompt into that model's cache, and the write has a cost. On models that return a token, redeem fallback credit to avoid paying it.

**4. Persist the model that answered.** After the loop, read `response.model` in the Python SDK and save it with the conversation. If `claude-haiku-5-5` declined and `claude-sonnet-5-5` replied, later turns of that conversation should be sent to `claude-sonnet-5-5`.

Items 2 and 4 interact. Because the conversation remains on the second model, any settings adjusted for the retry have to be used on the later turns too, not only on the single retried call.